# MCP servers and managed policy in Claude Desktop v5.1231.0

MCP servers reach a Claude Desktop session from more than one place. A person can add them in the app, and an administrator can define them in `managedMcpServers`. The release of 2026-11-10, v5.1231.0, touched both routes.

## Servers added in the app

In Code sessions on the computer, servers added in the desktop app, including desktop extensions, began to follow three controls in an administrator's Claude Code managed settings: the MCP allow list, the deny list and the plugins-only setting. The session's MCP list named the servers that were kept out.

## Servers defined by the administrator (third-party deployments)

A local entry in `managedMcpServers` was allowed to omit its own `command`. The condition was that `platformOverrides` names nothing but `win32`, `darwin` or `linux`, with a `command` for each one named. The server then ran only on those systems. Older versions drop such an entry and, if the list ends up empty, block the MCP tools of plugins, so all devices must be updated first.

## Servers that call Google Cloud

With Sign in with Google on Vertex AI, MCP servers on the computer, hooks and Code tab commands that call Google Cloud came to need the person's own Google Cloud credentials on that computer. One way to create them:

```bash
gcloud auth application-default login
```

## Conflicting managed settings (third-party deployments)

When other Claude Code managed settings overrode the app's policy on a computer, a new warning appeared. Administrators could find it, with the fix, in the diagnostic report and as an event at their OTLP collector. Local Code sessions displayed a notice.